Dmitri runs a small online shop's infrastructure. His order service should be reachable only by other services, a test build needs quick outside access, and the live storefront needs public traffic sent to different places depending on the address requested.

The example Kubernetes Operations skill in Anthropic's plugin-dev advanced plugin example (the enterprise-devops sample in anthropics/claude-plugins-official) matches Service types to those needs. ClusterIP is for internal communication, which suits the order service. NodePort is for external access in non-production, which suits the test build. LoadBalancer is for external access in production, which suits the storefront.

Ingress answers the routing question. The skill describes it as HTTP/HTTPS routing and lists four functions: path-based routing, host-based routing, TLS termination and load balancing. Dmitri would use it to direct requests by URL path or by hostname.